**Two sessions sharing one store, and who wrote what**

Session A saves a project convention to a shared memory store, and session B later finds it there. The record of that change, called a memory version, is immutable and attributed to session A. Claude Managed Agents provides this behavior for memory stores (beta) attached with `read_write` access, whose writes go back to the store and stay synchronized among the sessions using it. Timing depends on the sandbox. If session A runs on a self-hosted sandbox, it edits a local copy, and the convention arrives in the store, and becomes visible to session B, only when the worker syncs.